When a large language model or an agent-based system knows exactly which S&P Global data it needs, the Claude marketplace offers a plugin for that case. It gives structured access to the data through an API, and its tagline reads "Deterministic access to S&P Global data". The plugin is called S&P - Deterministic Retrieval, and its page is claude.com/marketplace/plugins/s-p-global.